**How to prepare for using the Clinical Trial Protocol skill**

The Clinical Trial Protocol skill is a Claude Code skill that ships in the Claude for Healthcare plugin from anthropics/healthcare. The plugin is experimental and not validated for clinical use.

**1. Install the plugin.** Its README gives two commands:

```
/plugin marketplace add anthropics/healthcare
/plugin install healthcare@healthcare
```

**2. Provide the three dependencies.** The Python packages `scipy` and `numpy` are needed for sample size calculations. The ClinicalTrials.gov MCP (Model Context Protocol) server is needed to search for similar trials. WebSearch is needed to locate FDA guidance documents. Complete installation and usage instructions are in the skill's `SKILL.md`.

**3. Learn the order of work.** There are six steps: Initialize (0), Research (1), Foundation (2), Intervention (3), Operations (4) and Concatenate (5).

**4. Expect the protocol to arrive in modules.** The skill has a modular, waypoint-based design, so that the drafting stays within output token limits. If the work is interrupted, it can be picked up again from any step.

**5. Take part in the sample size calculation.** The skill's statistical power analysis is interactive. Its recommendations are research-driven, drawing on ClinicalTrials.gov and on FDA guidance documents.

**6. Arrange for a biostatistician.** A sample size calculated by the skill is not final. The skill's README requires biostatistician review and sample size validation before a clinical study goes ahead.